**Turned off on the profile, still needed in Google Cloud**

An end customer who holds their own bucket and key for Enterprise Frontier Safeguards (EFS, beta) may assume that a resource can be dismantled once the platform has taken it off their user profile. It can't, because Anthropic still depends on it for what was stored earlier. The holder keeps it working in Google Cloud whether it was turned off, removed, or replaced. On Claude Models on Google Cloud (Google managed), those changes are made through the beta data controls API.